**Q: As long as the conformance tests stay green, an MCP SDK can't be demoted. Correct?**

Not correct. Test failures are one route to a lower tier for a Model Context Protocol (MCP) SDK, but there are two others. An SDK may be relegated if issues remain unaddressed for two months. A Tier 1 SDK may also be relegated if it consistently fails to surface specification deprecations, which the Tier 1 SDK Obligations require it to do. In every case the MCP SDK Working Group decides on the relegation and records it together with its rationale.